Before writing any code, Tomás, a solutions engineer at a Zoom reseller, has to decide which permissions his app should ask for so it can create quotes and read invoices. He hoped one broad permission would cover everything. The Zoom Commerce API reference in the partner-built Zoom plugin, kept in the GitHub repository anthropics/knowledge-work-plugins, advises checking more closely. It notes that scope names, the names of the permissions an app requests, are defined per operation and frequently use granular scope names.

The reference's tables list methods, paths, summaries and operation IDs, not scopes. It tells developers to check the Zoom API Hub operation page for the exact scopes before implementation. Tomás therefore looks up `createQuote` (`POST /commerce/quote`) and `getInvoiceDetail` (`GET /commerce/invoices/{invoiceNumber}`) separately on the API Hub.